Google Tag Manager Skills by PaidSync.ai, a Claude marketplace plugin, includes six skills: gtm-cleanup, gtm-consent-mode-check, gtm-container-audit, gtm-conversion-tags-check, gtm-publish-review and gtm-tag-build. Together they cover a container audit, a conversion tags check, a consent mode check, tag building, publish review with rollback, and cleanup of unused tags, triggers and variables in Google Tag Manager.